**Worked example: building a document conversion tool with Claude Code**

A developer needs to add a document conversion tool to a project that already has several tools and some helper functions. The feature is complex, so she uses the planning-first workflow in Claude Code: supply context, get a plan, then implement.

*Step 1, context.* She identifies the relevant files and has Claude read them before anything else.

```
Read the existing tool examples and the helper functions in this project.
```

*Step 2, plan.* She describes the goal and specifically rules out code for now.

```
I want a tool that converts documents. Plan out the implementation
steps. Do not write any code yet.
```

She reads the plan and moves on only when it looks solid.

*Step 3, implementation.* Claude can now write code that rests on the files it examined and on the plan it produced.

```
Implement the solution following the plan.
```

The remaining chores also go to Claude Code, which handles routine development tasks as well as writing code. It can set up project environments, install dependencies, run test suites and interpret their results, and stage and commit changes with descriptive commit messages. She finishes with two more requests:

```
Run the test suite and explain the results.
```

```
Stage the changes and commit them with a descriptive message.
```

The first three prompts correspond to the three steps of the workflow, in order, and the last two use Claude Code for testing and version control.